**A brief reply that took a long time**

A two-line answer from the Claude API can still be slow to complete. The visible length is only part of what the model generated, and generation proceeds token by token, with each one adding to the wait. If the model reasoned at length before those two lines, that reasoning was written sequentially as well. The time went to thinking tokens, which count toward time to finish just like reply text, so reducing either kind makes the response end sooner.